Challenging LLMs that have limited context, and encouraging an MCP server's tools to return less information, are the two stated effects of evaluation questions that take dozens of tool calls. Such long questions are therefore permitted. Most questions, though not necessarily all, should mirror information retrieval tasks that a human working with an LLM would care about. Both points belong to the tool-testing guidelines of the MCP Server Evaluation Guide, a document in Anthropic's mcp-builder skill in the anthropics/skills repository.